To join or start a Zoom meeting from a macOS app built on the Meeting SDK, several items must be in place. The meeting is identified by `meetingNumber` and its password. The signature/JWT for the Meeting SDK has to be backend-generated, and the Meeting SDK app's Client ID and Secret are required as well. Flows in which a host starts the meeting add a ZAK when needed. The Zoom plugin for Claude gives this list in the credentials step of its Meeting SDK macOS 5-Minute Preflight Runbook.